Developers calling the Messages API on the Claude API who want long conversations summarized automatically can choose Claude Haiku 5.5; Claude Sonnet 4.6, 5, 5.5 or 5.6; Claude Opus 4.6, 4.7, 4.8, 5, 5.5 or 5.6; Claude Mythos Preview or Claude Mythos 5, 5.1 or 5.2; or Claude Fable 5, 5.1 or 5.2. Each of these models supports the beta feature that does this work, threshold compaction.